**Q: How do I get Claude to make me a PDF through the API in Python?**

Load Anthropic's `pdf` skill through the `container` parameter of a beta Messages call. The Claude Cookbook notebook "Introduction to Claude Skills" (October 14, 2025, default model `claude-sonnet-4-6`) does it this way with the Anthropic Python SDK:

```python
from anthropic import Anthropic

client = Anthropic()
pdf_response = client.beta.messages.create(
    model="claude-sonnet-4-6",
    max_tokens=4096,
    container={"skills": [{"type": "anthropic", "skill_id": "pdf", "version": "latest"}]},
    tools=[{"type": "code_execution_20250825", "name": "code_execution"}],
    messages=[{"role": "user", "content": "Create a professional invoice PDF for $500 consulting services"}],
    betas=["code-execution-2025-08-25", "files-api-2025-04-14", "skills-2025-10-02"],
)
```

The `container` names the skill, the code execution tool supplies the environment where the file is built, and `betas` turns on three beta features: code execution, the Files API and Skills. The response carries a file ID, which you use to download the PDF.